To swap an old color-grading helper for a new one in the Slack channels where Claude assists editors, a film post-production studio's Python developer needs a short, safe script. The Claude Tag API (beta, Claude Enterprise only) handles this through the plugin list of the Bundle, which supplies Claude's tools in those channels. The pattern is retrieve, edit, update:

```python
client = anthropic.Anthropic()
bundle_id = "capp_011CZkZjLP1cWxj5EtMmdgbq"

current = client.beta.organization.claude_tag.bundles.plugins.retrieve(bundle_id)
ids = [p for p in current.plugin_ids if p != "plugin_01Hq3vX8kZcN2mB7pR4tY9wL"]
ids.append("plugin_01Mr2wP7sU3aJ8vX5cY6nS9t")

result = client.beta.organization.claude_tag.bundles.plugins.update(
    bundle_id, plugin_ids=ids
)
print(result.plugin_ids)
```

Whatever `plugin_ids` omits is removed from the Bundle, which is why the script starts from `current.plugin_ids` and changes only two entries. The update's response holds the new list, so the final `print` shows what the Bundle now contains.